# Reference: what a mid-conversation system message leaves behind after compaction

A mid-conversation system message is a `role: "system"` entry inside `messages` on the Claude API. When compaction (beta, header `compact-2026-09-04`) covers such an entry, the entry is summarized along with everything else. Its contents fare differently:

| Content of the message | After compaction |
|---|---|
| Text instruction | Stops applying |
| Per-message effort level | Stops applying |
| Tool change | Can carry over |

**Carrying tool changes over.** Include the `inline-tools-2026-09-15` beta header when you request compaction, and the returned block lists the changes in its `tool_changes` field. Don't modify the block, and repeat that header whenever a request includes it. The API applies the recorded changes on each such request. Without the field, the block is still accepted, no changes take effect, and you have to restate them.

**Restating anything.** An instruction, effort level or tool change goes in a new system message, and `messages` follows this order:

1. The compaction block.
2. Kept turns, if there are any.
3. The new `user` message.
4. The `role: "system"` message.

Later requests leave these entries untouched and add turns after the system message.

**Why the position matters.** Kept turns follow the block. They are either recent turns omitted from the compaction request or turns that arrived during background summarization. If you return their thinking blocks to a model with preserved thinking, such as `claude-haiku-5-5`, a system message placed before or among them invalidates every kept thinking block after it. The concern for thinking arises only when you both send thinking back to such a model and keep turns.